**The Members' computers setting in CMEK organizations**

**Members' computers**, found in **Organization settings > Claude Science**, is off by default in organizations that use customer-managed encryption keys (CMEK). An Owner turns it on to let members run Claude Science code on their own machines. SSH takes two more things: **SSH** stays on, and **Desktop** gets turned on in **Organization settings > Claude Code**. **Desktop** also applies outside Claude Science. These options are unavailable if the key covers only some workspaces.